As files accumulate in a Claude project and the content nears or passes the context window limit, Claude changes how it handles that content without any action from the user. No configuration step is involved, and the sign that the change has happened is a visual indicator on the project. On Pro, Max, Ultra, Team, and Enterprise plans, that indicator means retrieval augmented generation (RAG) is now enabled.